**Which IDs a redaction request needs on the Claude API**

Redacting a memory version (a single entry in a memory's history) on the Claude API takes two identifiers, and both travel in the URL path. The first says which memory store holds the version: an ID that begins with `memstore_`, passed as the string parameter `memory_store_id`. The second picks the version to be redacted: an ID that begins with `memver_`, passed as the string parameter `memory_version_id`. Together they complete the beta Redact a Memory Version route:

```
POST /v1/memory_stores/{memory_store_id}/memory_versions/{memory_version_id}/redact
```